**Startup model checks when the default model is unavailable on Amazon Bedrock**

Claude Code's startup model check on Amazon Bedrock confirms at launch that the account can use the planned models, and it handles a missing default by falling back. When you haven't pinned a model and the default isn't available, Claude Code shows a notice and uses an earlier model version for that session. If no Opus version is available, it uses a Sonnet model. Enabling the model that the notice names, or pinning a version of that model, stops the notice.